`anthropic.BetaToolUnionParam` is the Go SDK union type for entries in a beta request's `Tools` list on the Claude API. Its `OfAdvisorTool20260301` variant declares the advisor tool (beta) and holds an `&anthropic.BetaAdvisorTool20260301Param{}`. The `Model` field of that struct names the advisor model, which must be >= the request's top-level (executor) model or the API returns 400. The constant `anthropic.AnthropicBetaAdvisorTool2026_03_01` in `Betas` enables the feature.

```go
Tools: []anthropic.BetaToolUnionParam{
    {OfAdvisorTool20260301: &anthropic.BetaAdvisorTool20260301Param{Model: "claude-opus-5-6"}},
},
Betas: []anthropic.AnthropicBeta{anthropic.AnthropicBetaAdvisorTool2026_03_01},
```